# Timeline of one session: a coding agent on Claude Opus 5.6 that never edits its prefix

This walkthrough follows a Claude API coding agent with prompt caching on. Whenever something has to change, the agent appends to `messages` so that the cached prefix stays as it was.

**Turn 4: a test runner becomes available.** Adding it to the top-level tool definitions would invalidate the cache. The agent uses a `tool_addition` block, and later a `tool_removal` block, enabled by either `mid-conversation-tool-changes-2026-07-01` or `inline-tools-2026-09-15`. The same step would not work on Claude Sonnet 5, which lacks support for these blocks.

**Turn 9: a one-turn nudge.** The agent needs a reminder to rerun the tests. Inserting it now and deleting it on the next request would break the cache. It goes in as a turn-scoped system message with `clear_at: "next_user_message"`, under `mid-conversation-system-clear-at-2026-08-21`, and remains in the transcript. A deployment without that beta would append a text block after the `tool_result` blocks and retain each earlier copy.

**Turn 15: a harder bug calls for a different effort level.** The top-level setting stays fixed. The agent appends an empty-content system message, with the chosen level replacing the dots:

```
{"role": "system", "content": [], "output_config": {"effort": ...}}
```

This needs `mid-conversation-output-config-2026-07-01` and a supporting model, and Opus 5.6 is one.

**Turn 22: a lasting rule.** The user asks for shorter commit messages from now on:

```json
{"role": "system", "content": "Keep commit messages to one line."}
```

Of the four changes, only this plain system message works without any beta header. The tool, reminder and effort forms each depend on their own.